**Q: If I run `/brand-voice:generate-guidelines` in Cowork without picking a folder, it reads my files first and only complains when it's time to save, right?**

No, the check comes first. In Tribe AI's Brand Voice plugin, the command's mandatory first step, before reading sources or processing arguments, is to verify that you have a working folder selected for the session. With none selected, it tells Claude to stop and warn you: "You don't have a working folder selected. Without one, I can't save guidelines to a file — they'll only exist in this conversation and won't persist to future sessions. Please select a working folder and re-run this command. If you'd like to proceed anyway, let me know." Claude is then told to wait for your confirmation before continuing.